A long web search turn in the Claude API can stop with a `server_tool_use` block at the end and no result for it. No `tool_result` is owed in this state, since none of your client tools is being waited on. Passing the assistant content back exactly as received, with the same tools defined, lets the turn go on; if the request enables the Resumable Messages beta, use the response's resumption token to continue. The `stop_reason` that identifies this case is `pause_turn`.